**First chatbot on the Claude API here. Each turn resends the system prompt and the whole conversation. A friend said caching makes the repeated part free. True?**

The repeated part gets cheaper, but it isn't free. The feature is prompt caching: portions of a prompt that were already processed, such as a large system prompt, a document or conversation history, are reused across API calls instead of being reprocessed. That lowers both cost and latency.

You pay at two points. A cache write is billed when content is first stored, and a cache read, also called a hit, is billed when a later request retrieves it. Both prices are multiples of the model's base input price. Writes cost more than ordinary input, while reads cost a fraction of it, and that fraction differs by model.